A full picture of the attacks aimed at a business comes from connecting separate signals, according to Doppel's Claude Marketplace listing. Signals that would otherwise stay isolated are linked into one campaign, and what is learned goes toward strengthening the business's defenses. Doppel, a Claude-powered social engineering defense platform, offers this under the name Threat Intelligence.